Advanced strategies for Claude ticket routing each match a particular problem:

- A taxonomic hierarchy of classifiers, meaning intents arranged in a tree with classifiers at every level, is for 20+ intent categories.
- Similarity search retrieval from a vector database is for highly variable tickets.
- Explicit instructions or examples in the prompt are for expected edge cases.

They are worth considering in complex scenarios, as additions that go beyond standard prompt engineering techniques and guardrail implementation strategies.